**A colleague mentioned that Pratham built an "ATM" with Claude. I assume that's just an auto-grader?**

It does more than grade. ATM stands for Anytime Testing Machine, and it is the education nonprofit Pratham's end-to-end practice assessment system, which uses Claude on the Claude Platform. The system uses Claude for four jobs: generating questions aligned to the curriculum, digitizing answers that students have written by hand, grading those answers against structured rubrics, and delivering personalized feedback. Grading is therefore one stage in a pipeline that begins with creating the practice questions and ends with feedback for the individual student. Pratham created it because it never had enough people to grade enough practice exams.